**How do I confirm that two requests really ran in the same workspace? Cache diagnostics keeps returning `previous_message_not_found`.**

The check depends on your platform:

- **Claude API:** compare the `anthropic-workspace-id` response header on the two responses.
- **Claude Models on Google Cloud (Anthropic managed):** compare the workspace ID in the two request URLs.

This matters because cache diagnostics, which compares a Messages API request with the one named by `previous_message_id`, needs both requests to have run in the same organization and workspace. Differing IDs explain your result. If the workspaces match, consider the other typical causes: the earlier request omitted the `diagnostics` object, or too much time passed between the two.